# Decision guide: your own terminal or an excluded command in Claude Code?

Claude Code's Bash sandboxing confines the shell commands that Claude runs. Some failures are solved by doing the work outside the sandbox, and there are different ways to get there. Match the situation to the route.

**Is a GPG-signed commit failing with `gpg: signing failed: No secret key`?** The sandbox hides `~/.gnupg` by default, which is why the commit can fail. Make the commit outside the sandbox. You can run `git commit` in your own terminal, or, if Claude offers an unsandboxed retry, approve it.

**Did a merge or checkout print `unable to unlink old`?** Use a terminal outside Claude Code. The sandbox kept Git from replacing a file, such as one at a protected path, and Git may have changed branches while that file stayed the same. Look at `git status` for partially updated files, look at `git stash list` for stashed changes, and then complete the merge or checkout in that terminal.

**Are `docker` commands failing?** This case calls for a setting. Add a pattern to the `sandbox.excludedCommands` list so that the commands you need run unsandboxed:

```json
{
  "sandbox": {
    "excludedCommands": ["docker compose *"]
  }
}
```

Two cautions go with this route. An excluded command can use every file and host that you can, so the pattern should match only the `docker` commands you actually use. Claude should also write these commands without `cd`, since `cd` can leave the command inside the sandbox.